# A conversation about thinking and clicks

Two engineers were tuning an agent that fills in desktop forms with Claude Sonnet 4.6. That model supports computer use only through the `computer_20251124` tool version, which needs a beta header. They were discussing `effort`, the setting that Anthropic's internal benchmarking for this tool gives advice on.

**Ines:** Accuracy is what I care about, so I was going to set `max`.

**Tobias:** On Claude Sonnet 4.6 the advice is to stay away from `max`. You pay for extra tokens, and accuracy on UI tasks doesn't go up. The same holds for Claude Opus 4.6.

**Ines:** Where should we start, then?

**Tobias:** At `medium`. For those two models it's the suggested default, because the ratio of accuracy to cost is best there.

**Ines:** The overnight job is different. It has to be cheap, so I planned to disable thinking completely.

**Tobias:** Try `low` first. On Claude Sonnet 4.6 and Claude Opus 4.6, `low` produces fewer output tokens than running with thinking disabled.

**Ines:** That sounds backwards.

**Tobias:** Count the whole loop. At `low` those models make fewer mistakes, and each mistake avoided is a retry that never happens. It's a strong option when a loop is cost-sensitive.

**Ines:** Suppose we switch to Claude Opus 4.7 next quarter. Do we keep `medium`?

**Tobias:** No. The suggested default for Claude Opus 4.7 with `computer_20251124` is `high`. For workloads where throughput or cost dominates, the suggestion is `low`.

**Ines:** And these settings carry over to `computer_toolset_20260801`?

**Tobias:** The benchmarking covers `computer_20251124` on the models that use it, so I'd cite it only for that tool and those three models.